# Planning note: choices to settle before an EFS application through a vendor

This note is for an Organization Admin whose software vendor has asked the company to apply for Enterprise Frontier Safeguards (EFS, in beta) for its use of Claude in the vendor's product. The work happens in the Verification Portal, Anthropic's program application site. Some answers there are hard to change, so they are worth deciding in advance.

**Which organization applies.** The company files a single application. With several Claude organizations, choose the applicant before opening the vendor's link. That is the organization to sign in to; a company without one creates it and selects **Company or organization**. After sign-in, **Link profile** ties the organization to the admin's user profile at the vendor. The admin then opens **Enterprise Frontier Safeguards** from the programs on offer, starts the application, and picks **From a platform's link** if asked about the way of applying.

**How each cloud account is used.** Linking a cloud account can bring up a question about internal use versus customer use. A later change to the answer may need a support request.

**What setup commits the company to.** After approval, the admin reads what getting access changes, goes to https://portal.anthropic.com, opens **Enterprise Frontier Safeguards** under **Programs**, and clicks the setup button, such as **Finish setup**. Setup requires stating whether each organization is for internal use or customer use, as the setup guide defines them, then confirming the program requirements and accepting the terms. The company can't itself undo some of these actions, including selecting **Customer use**, accepting the terms, and linking another of its organizations.